The manufacturer's domain is allowed everywhere, yet an appliance-repair assistant cannot open the manual for a dishwasher. The assistant had composed the address itself from the model number, following the pattern of other manuals.

This matches a rule in Claude Managed Agents (beta): `web_fetch` opens only URLs that have already appeared in the session. A constructed address that never appeared there is not opened.

The rule is additional. The tool's domain list and the organization's web search and web fetch settings in the Claude Console still apply, and in a `limited` cloud environment the allowed hosts do too. Allowing the domain does not lift the rule.

The developer changes the app so that the manual's exact URL appears in the session before the assistant needs it, and leaves the domain list as it is.